JSON output schemas in Claude structured outputs are compiled by the Claude API before Claude runs, and a large one can add latency at that stage. Any change to the schema triggers compilation, including an edit that touches only a `description`. Leaving the schema alone does not guarantee that the step is skipped, since the same schema can be compiled again. Some rules differ on Claude 5.5 and earlier models.